A research director keeps receiving drafts whose "what could go wrong" pages name three vague dangers, all about competitors. She wants a fixed standard for how many dangers to cover, of what kinds, and at what length.

Step 6 (Risk Assessment) of Task 1 (Company Research) in the initiating-coverage skill provides one. The skill is in the equity-research plugin of Anthropic's financial-services GitHub repository. It tells Claude to identify 8-12 distinct risks and to cover all four categories, listed with these counts:

- company-specific: 4-6 risks
- industry/market: 3-4 risks
- financial: 2-3 risks
- macroeconomic: 2-3 risks

Each risk needs a description of 50-100 words. A draft with three competitor worries would miss the standard twice: it falls short of eight risks, and it leaves categories uncovered. In the finished research document, the Risk Assessment section has a target of 600-900 words.